**Our org has Enterprise Data Controls. Who do I email to get Access Transparency going?**

You may not need to email anyone. Organizations with Enterprise Data Controls or Enterprise Frontier Safeguards don't have to request Access Transparency, the audit record of human access to your data by Anthropic personnel. On Claude Platform, Claude Platform on AWS and Claude Models on Google Cloud (Anthropic managed), it turns on automatically for a workspace once you take certain steps in that workspace. That automatic route works per workspace. To enable Access Transparency for your whole organization, contact your Anthropic account representative. Anthropic then confirms that you meet the eligibility criteria and enables the capability at the organization level.